**Q: A colleague says the run1-toml TypeScript port kept Python's snake_case names on purpose. True?**

Your colleague is right. The Translation Rulebook for toml 0.10.2 in anthropics/code-migration-kit-with-claude-code says that all function, class, method and parameter names are preserved exactly from the Python source, including snake_case, with no renames. Its stated reasoning is "Parity debugging beats TS style", where parity means matching the Python package's behavior. File paths follow a fixed pattern as well: `toml/<name>.py` maps to `src/<name>.ts`, and `toml/__init__.py` maps to `src/index.ts`.